**Questions and Answers: When a Claude Support Chatbot Should Hand Off, and What Customers Think of It**

*Should the chatbot resolve every inquiry without a person?*
The usual goal is lower than that. Deflection rate, the percentage of customer inquiries that the chatbot handles successfully with no human intervention, typically has a target of 70–80 percent. Where a team lands in that range depends on how complex its inquiries are.

*How do we know that the right conversations reach human agents?*
Measure escalation efficiency, which is Claude's ability to recognize that a query needs a human and to escalate it appropriately. Compare the conversations that were correctly escalated with those that should have been escalated but weren't. Escalation accuracy should reach 95 percent or higher.

*Is sentiment maintenance the same thing as CSAT?*
They are separate business-impact metrics with separate methods. For sentiment maintenance, sentiment analysis tools score the start and the end of each conversation, and the aim is for sentiment to hold steady or improve in 90 percent of interactions. The customer satisfaction (CSAT) score reflects how satisfied customers are with the chat, and it usually comes from post-interaction surveys. Aim for 4 out of 5 or higher.

*Does a customer who starts neutral and ends neutral count against sentiment maintenance?*
No. Maintained sentiment counts toward the 90 percent just as improved sentiment does.

*How many minutes should a resolution take?*
No fixed number applies. Average handle time (AHT), the mean time the chatbot needs to resolve an inquiry, varies widely with the complexity of the issues. The general aim is relative: an AHT below that of human agents.